**Worker session threads in the orchestrator pattern**

A worker instance in the Claude Managed Agents (beta) orchestrator pattern is a running copy of the cheap agent to which a frontier orchestrator delegates its reading. Each instance researches one focused sub-question, and it does so in its own session thread. Because the threads are separate, the large web pages that a worker reads never enter the context of any other agent, including the orchestrator and the other workers.